**New to Claude's analytics API here. Can I leave off the end date and get everything since January in one request?**

No. A single call to the beta token usage endpoint, `GET /v1/organizations/analytics/usage`, can span at most 31 days, so a longer period takes several requests. If you omit `ending_at`, it defaults to now or to `starting_at` plus 31 days, whichever is earlier.

That default only exists when `time_bucket_width` is unset. Once you split results into time buckets, `ending_at` is required. The end is exclusive, so a full March ends at midnight on April 1:

```
?starting_at=2026-03-01T00:00:00Z&ending_at=2026-04-01T00:00:00Z
```

Grouping by `claude_project_id` or by a tag in `group_by[]` can lower the 31-day limit and can make `ending_at` mandatory.